**Q: A member's plugin got published to our Claude org. Where do I manage or remove it now?**

Look on the **Inventory** tab of **Plugins & skills** in **Organization settings**. On Team and Enterprise plans, a plugin that a member published is listed there alongside your organization's other plugins. From **Inventory** you set its availability, meaning whether it's hidden, available for members to install, installed for everyone, or required. To remove it, delete it from the plugin's menu. If your **Organization settings** shows a **Library** group instead, the **Plugins** page lists the same items. A role that only views libraries doesn't get the availability settings.